`scope.workspace_id` has been the place to read an API key's workspace in the Admin API since Claude API version `2026-10-21`, which stopped returning `workspace_id` on keys. Whether the field is there depends on the key's scope. A key belonging to a workspace has it, holding that workspace's ID, and this includes keys in the default workspace. A key scoped to the organization has no `scope.workspace_id` at all.